The `fto-triage` memo, produced by the freedom-to-operate triage skill in the ip-legal plugin of Anthropic's claude-for-legal repository, ends with a Citation verification section. It requires every patent number, claim quote, date and prosecution fact to be checked against the authoritative source before anyone relies on it: USPTO PatentCenter / PAIR, the EPO register or a national equivalent. It calls claim quotes "the most common error site" because a single word changes the analysis, and closes with "Do not cite a result you cannot open."